**Q: My Claude app defines lots of tools. My understanding is that there's a flag that keeps a tool out of the initial prompt until tool search turns it up. Have I got that right?**

You have. The flag is `defer_loading`, an optional boolean on tool definitions in the Claude Messages API, such as the custom `Tool` object. When it is true, the tool is not included in the initial system prompt. It is loaded only when tool search returns it via a `tool_reference`, so a deferred tool depends on tool search to become available.

```json
{
  "name": "lookup_order",
  "input_schema": { "type": "object" },
  "defer_loading": true
}
```

The API's tool types include two for tool search: `ToolSearchToolBM25_20251119` and `ToolSearchToolRegex20251119`.